**Finding the entries and the cursor in a destination workspace listing**

After asking the Claude API for a telemetry destination's workspaces, a client needs two things: the entries themselves and a way to continue. The entries, newest at the front, are `BetaTelemetryDestinationWorkspace` items in the array called `data`. The way to continue is `next_page`, typed as string or null, with null on the last page. Together they form the return value of the beta List Telemetry Destination Workspaces endpoint.